An application built for Claude Models on Google Cloud (Google managed) can resume stopped turns with tokens through the Resumable Messages beta. The general rules for that feature list `thread` among the fields a resuming request may change, which might suggest that threads work here too. They don't: whether Resumable Messages is turned on or off, the Google managed platform doesn't offer message threads.